**Worked example: reading a bucket with the `anthropic_beta_external_storage` data source**

Suppose a configuration that uses the Anthropic Terraform provider (public beta) needs the name of a bucket that holds inference data through External Storage. The data source requires a single argument, the string `external_storage_id`. An External Storage ID starts with `estrg_`, and the value below is a placeholder.

```hcl
data "anthropic_beta_external_storage" "example" {
  external_storage_id = "estrg_..."
}

output "bucket_name" {
  value = data.anthropic_beta_external_storage.example.provider_config.aws.bucket_name
}
```

Through Claude Platform on AWS, storage whose `provider_config.type` is `aws` is identified by its bucket ARN instead, written `arn:<partition>:s3:::<bucket_name>`, with `<partition>` being the partition of the bucket's region. The read-only `id` uses the same format.

The output reads `provider_config.aws.bucket_name`, which gives the name without `s3://`. Beside it are `account_id`, the 12-digit ID of the AWS account that owns the bucket, and `region`. For a Google Cloud bucket, `provider_config.gcp` supplies `bucket_name` without `gs://`, `project_number` for the project that holds the bucket, and `region`.

Other values the example could export are the remaining read-only attributes: `created_at`, `display_name` (null if none was set), `id`, `setup_template_version`, `status`, `updated_at` and `user_profile_id`, which names the user profile the storage is bound to or is null.

This block omits `betas`, the one optional argument. The `anthropic-beta` header still carries `efs-2026-10-01`, which is always sent, along with the provider's own `betas`. A list of strings in `betas` would add further values to that header.